Priya leads a team of six engineers and has been asked why a feature planned for spring is still unfinished. Her developers work full weeks, yet much of their time goes to tracking down bugs and cleaning up old code. She wants an outside number showing how common this is.

Anthropic's guide "The Code Modernization Playbook" supplies one, attributed to McKinsey: the average developer spends 17.3 hours each week dealing with technical debt, bad code and maintenance tasks like debugging and refactoring instead of building. The guide cites the figure under the trend it calls decreasing developer productivity, one of three that it says block digital transformation. When Priya quotes it, she should credit McKinsey and present the 17.3 weekly hours as an average across developers, not a measurement of her own team.